An operations analyst sorting old estimates wants to separate those whose geometry came out of modeling software from those someone typed in by hand. She asks whether the records say.

In the Claude for Manufacturing plugin, they carry a field for it. `cad_backend` travels with every output that came from CAD, on the variant manifest and on the geometry estimate alike. Its value is `fusion`, or `none` for anything hand-authored. The plugin's CAD adapter reference gives two reasons. A record with no backend cannot be told apart from one nobody thought to check. And Fusion is the only CAD backend the plugin reaches today; on the day a second CAD connector appears, every existing record needs to already carry the field it will be filtered on. The analyst filters on `cad_backend` to split her list.